**Holding Claude Code users on Claude Opus 5.5 on Amazon Bedrock**

To keep an organization's Claude Code users on Claude Opus 5.5 on Amazon Bedrock, which zero data retention calls for until the AWS or Anthropic account team confirms the account, an administrator places an Opus 5.5 model ID in managed settings. One such ID is `us.anthropic.claude-opus-5-5`. Mantle takes the same ID without the `us.` prefix, as shown below. The variable that holds the value is `ANTHROPIC_DEFAULT_OPUS_MODEL`.

```json
{
  "env": {
    "ANTHROPIC_DEFAULT_OPUS_MODEL": "anthropic.claude-opus-5-5"
  }
}
```